**I assumed a PR that edits `.claude/approvals.yml` gets judged by its own new rules. Is that right?**

It isn't. Claude Approvals evaluates a pull request that changes a policy file against the rules currently on the default branch, so the edited rules don't govern the pull request that introduces them.

After the change merges, the timing depends on the pull request. Newly opened ones get the new rules. Ones that were already open pick them up at their next evaluation. Allow for a short lag as well, because Approvals can keep reading the earlier copy of the policy for a few more minutes. Commenting `@claude approvals rerun` on an open pull request evaluates it right away.